**Port 6277 and the MCP Inspector**

Port 6277 is where the development server runs in the Claude Academy course "Building with the Claude API" when a Python Model Context Protocol (MCP) server is opened for testing. Along with the server comes a local URL, which the developer opens in a browser to reach the MCP Inspector dashboard. Both result from this Python MCP SDK command:

```bash
mcp dev mcp_server.py
```

Version 1 of the inspector is the one in the course's video and pictures; the command now launches version 2.